**A Java or PHP tool runner that keeps running out of context**

When a tool runner in Java or PHP accumulates more history than the context window can hold, the SDK itself won't summarize it, since client-side `compaction_control` isn't supported there. The same is true of C#, Go, and Python from v1.0 onward. In each of these Claude API SDKs the answer is server-side compaction, requested by adding an edit to the request's `context_management` parameter. The edit to pass is `compact_20260112`.